**I got `registration_pending` along with `x-should-retry: false`, and the scan is still `processing`. So I leave it alone?**

On the first occurrence, upload the same files again despite both signals. The error means the Plugins API stored your files without finishing the registration of their skills with claude.ai, and another upload reruns it. The method depends on which endpoint failed.

After Create a plugin, the plugin already exists, and resending the create returns `409 plugin_name_taken`. Upload the files as a version of the plugin named in `details.plugin_id`.

After Create a version, the stored version is `details.plugin_version_id`. Send the same request again, first waiting out `retry-after` if that header is present.

If the new upload succeeds, continue with the version in its response. Note that it is an additional identical version, normally served at once.